To tell which reply belongs to which meeting room, a coworking company's developer has been asking Claude to repeat the room number in the first line of every description, then parsing it out again. The Message Batches API, which processes many Messages API requests asynchronously, has a field for this.

Every entry in the `requests` array has two parts. `custom_id` is a string that the caller picks, and `params` holds the Messages API parameters: `model`, `max_tokens` and `messages`. In TypeScript:

```typescript
const messageBatch = await client.messages.batches.create({
  requests: [
    {
      custom_id: "room-204",
      params: {
        model: "claude-opus-5-6",
        max_tokens: 16000,
        messages: [
          { role: "user", content: "Describe a six-seat room with a whiteboard wall" },
        ],
      },
    },
  ],
});
```

The label returns on the matching result as `result.custom_id`. The code saves each description under that value, and the room number no longer has to appear in the prompt or the reply.